@-mentions in Claude Code leave out some symlinks that lead outside the project, starting with version 2.1.354. To attach one of them, the user adds a `Read` allow rule for the file that the symlink leads to. The same release changed link handling on Windows: project agents, commands and `.mcp.json` files that link to a network share load once the folder is trusted.